An engineering manager invited a new hire to the company's Claude Console organization with the basic `user` role. Now the hire needs more access, and the manager wants a script to promote him instead of clicking through the Console.

The Admin API handles this through `client.beta.organization` in the Python SDK (`anthropic>=1.1.0`, with an admin credential). The script filters the member list by email and then updates the organization role:

```python
INVITE_EMAIL = "new.hire@example.com"
teammate = next(iter(client.beta.organization.users.list(email=INVITE_EMAIL)), None)
if teammate is None:
    print(f"{INVITE_EMAIL} hasn't accepted yet")
else:
    teammate = client.beta.organization.users.update(teammate.id, role="developer")
```

The `None` check matters. `users.list()` doesn't return a person whose invite is still pending, so the lookup yields `None` until the hire accepts. The `admin` role is the exception to scripted promotion, because only the Console can grant it.